**GPLv3 section 2, Basic Permissions: duration, running and output**

Section 2 of the GNU General Public License v3.0, titled Basic Permissions, grants its rights for the term of copyright on the Program, the work being licensed. Those rights are irrevocable provided the stated conditions are met. It affirms unlimited permission to run the unmodified Program and acknowledges rights of fair use or their equivalent under copyright law. Output from running a covered work (the Program or a work based on it) falls under the license only if that output, given its content, constitutes a covered work. The anthropics/skills repository reproduces this text for FFmpeg 7.0.2 in THIRD_PARTY_NOTICES.md.